`datasourceFilter` and `datasourcesFilter` are two similarly named fields inside `requestOptions` on a Glean `/rest/api/v1/search` request. A datasource is the source app that a document comes from. The singular `datasourceFilter` is a string and restricts results to one app, for example `"slack"`. The plural `datasourcesFilter` is an array of strings and restricts results to several apps. The enterprise-search skill's API reference shows the plural form like this:

```json
"requestOptions": {
  "facetBucketSize": 10,
  "datasourcesFilter": ["confluence", "gdrive"]
}
```